"Structurally hardest case" is the term used in the math reference of Anthropic's `k12-lesson-plan-creation` skill for the form of a standard that students most often get wrong. The reference gives five examples. For K–2 story problems it is start-unknown. For decimal multiplication it is a product smaller than both factors. For the Pythagorean theorem it is the missing-leg case. For rounding it is a midpoint or just-below-boundary number. For proportionality it is a linear-but-not-proportional relationship. The list ends with "and so on for other standards".